**Q: If I drop a new Markdown file into my Claude Code plugin's `agents/` folder, it gets picked up automatically. Have I got that right?**

Yes. According to the agent-development skill in the plugin-dev toolkit, a plugin's agents live in its `agents/` directory, and all `.md` files in that directory are auto-discovered. The skill shows this layout:

```
plugin-name/
└── agents/
    ├── analyzer.md
    ├── reviewer.md
    └── generator.md
```

In this example, `analyzer.md`, `reviewer.md` and `generator.md` are all discovered because they are `.md` files inside `agents/`. Each agent file is Markdown with YAML frontmatter, and its body serves as the agent's system prompt. For a new agent, the skill's instruction is to save it as `agents/agent-name.md`.